**I'm setting up a brand-new Claude Enterprise organization. I assume web search starts off and I have to enable it myself, right?**

No, the default runs the other way. According to Anthropic's Claude changelog entry of December 16, 2026, web search is on by default for new Enterprise organizations. Web search lets Claude search the web and read linked pages, and search results count toward usage. The January 15, 2027 date in that same entry applies to existing Enterprise organizations that haven't saved a setting for web search, and to custom roles that can use chat. Anthropic also states that organizations with HIPAA or CMEK, and those on K-12 programs, aren't affected by this default.